Noor's simulation code lives on a cloud VM that she reaches with `ssh`. To get help from Claude Code she has been copying folders down to her laptop and uploading the results, and the copies keep drifting apart.

Claude Code can work on the remote machine itself, in either of two ways. She can run the Claude Code CLI directly on the VM. Or she can use an SSH session from Claude Desktop:

1. Add an SSH connection.
2. Start a session from the **Code** tab in Claude Desktop.
3. Pick the remote machine.

Claude then runs on that machine, which can be anything she is able to log in to with `ssh`, such as a dev box or a cloud VM. SSH sessions are also a good match for tasks that can keep running once she closes her laptop.